The configuration interaction audit in the Claude Security plugin tells Claude never to assert a joint effect of options from their names, from docs or from configuration intent. Each finding carries five records instead:

- the exact option names and values with their source layer
- the connecting code verbatim with file:line
- the trace from configuration load through normalization to the decision point showing the effect
- proof, from the loader's and validator's code, that the configuration is accepted without error, warning or documented description
- the minimal change from the default configuration that realizes it